`default_config` and `configs` are the two settings on an `agent_toolset_20260401` entry in a Claude Managed Agents agent's `tools` array. `default_config` holds the toolset's default settings, for example `{ permission_policy: { type: "auto" } }`. `configs` is an array whose items address individual tools by `name`; `enabled: false` disables the named tool. This TypeScript entry, passed to `client.beta.agents.create()`, disables both web tools:

```ts
tools: [
  {
    type: "agent_toolset_20260401",
    default_config: { permission_policy: { type: "auto" } },
    configs: [
      { name: "web_fetch", enabled: false },
      { name: "web_search", enabled: false },
    ],
  },
],
```